**Diagnosing a reply that ends early**

An answer that breaks off partway, after Claude spent a long stretch reasoning, may have run out of output room. The Claude API draws thinking and answer text from the same total, so heavy reasoning leaves less for the reply. The response signals this with `stop_reason: "max_tokens"`. The parameter to raise is the one named in that stop reason, `max_tokens`, which should be set high enough to hold the thinking as well as the response text.